Settings > Usage in Claude Desktop gained each person's own limits at the organization's model gateway in v19.56994.1 (2026-12-22), for third-party (3P) deployments. The release also added a notice that appears when a person is near a limit. Both apply where people sign in through the organization's identity provider or a credential helper, and the gateway has to answer this request:

```
GET /api/oauth/usage
```